Some sales items need a further step, such as figuring out an upgrade path, finding a purchasing route or escalating an issue to another team. The Nakama agents of Anthropic business development representative Shahboz Ibragimov do not stop and wait for him on these. The agent puts the item in the fleet's Slack channel and mentions Claude, which goes through the thread, consults the applicable rules and terms, sets out options, writes the needed drafts and brings him in only where a step needs review or sign-off. The Slack-based Claude doing this is Claude Tag.